**Who controls Claude's memory on Team and Enterprise plans**

Memory is the Claude feature that retains context from chats, such as a person's role and working style, and carries it into new conversations. In a Team or Enterprise organization, control over it is split between owners and members.

The organization-wide switch belongs to Owners and Primary Owners. It is located in Organization settings > Capabilities and is on by default. While it is on, each member manages a personal memory setting, visible in Settings > Your Claude. An owner has no way to turn memory on for an individual user.

The starting state of that personal setting depends on the organization's age. In organizations created on or after October 31, 2026 (Pacific Time), memory starts on for each member unless that member turned it off earlier with the same account, and members can turn it off at any time. In older organizations it is off until each member turns it on. An upgrade from another plan doesn't change the date that counts, which is the original creation date. Memory doesn't start on in HIPAA-enabled organizations, organizations on Claude's government platforms, or Claude for Teachers organizations.

Sensitive topics, meaning subjects like health, religious beliefs and politics, have a separate organization control. Enabling memory leaves sensitive topics disabled. Allowing them for the organization isn't sufficient either, because nothing in those categories is saved until each user opts in personally.

After opting in, the member controls those sensitive memories. The member can view and delete individual entries, or turn sensitive topics off to stop new ones from being saved. Owners can neither view nor edit a user's individual memories.